Parts of a ski resort concierge's prompt age at different speeds: its booking tools rarely change, while the snow and lift report is replaced daily. With one marker after the report, the morning update invalidates the stored tools as well. Claude prompt caching allows up to 4 cache breakpoints per Messages API request, each a block carrying `cache_control`. One breakpoint at the end of the tools and another after the report let the tools' entry still match when the report changes.

Caching sections that change at different frequencies is one reason for multiple breakpoints. The others are controlling exactly what gets cached and ensuring a hit when a growing conversation pushes the breakpoint 20 or more blocks past the last cache write. Breakpoints add no cost themselves. Automatic caching takes one of the 4 slots, and combining it with 4 explicit breakpoints returns a 400 error.